Retries for scheduled runs on a self-hosted Claude Managed Agents server apply to temporary errors, such as a rate limit. The server tries again every 2 minutes and keeps doing so for up to an hour. There is one exception: a scheduled deployment (an agent run at set times) whose schedule fires more often than hourly gets no retries.